**Can someone give me a curl command for listing Claude Tag's Slack channels? I thought `-d` was only for POST bodies.**

Here is a call to the beta List Slack Channels endpoint of the Claude API:

```bash
curl -G https://api.anthropic.com/v1/organizations/claude_tag/slack_channels \
    -H 'anthropic-version: 2026-10-21' \
    -H 'anthropic-beta: experimental-claude-tag-2026-10-21' \
    -H "Authorization: Bearer $ANTHROPIC_API_KEY" \
    -d 'slack_workspace_id=slack_workspace_id'
```

The `-G` flag makes curl send the `-d` value as a query parameter, so this remains a GET request. Replace the placeholder after the equals sign with Slack's identifier for your workspace, such as `T0123ABCD`. The API key comes from the `ANTHROPIC_API_KEY` environment variable and goes in the `Authorization` header as a bearer token.